**Operator questions about the `openshell-policy` quickstart**

*How does it attach to the `openshell` quickstart?*
Both live in anthropics/claude-quickstarts and run Claude Managed Agents sessions in NVIDIA OpenShell sandboxes. `openshell-policy` uses `ON_WORK_HOOK`, the policy hook in `../openshell/on-work.sh`, so polling, sandbox lifecycle and token handling remain `openshell`'s own. An adopter owns the rest: roughly 3,900 lines of Python under `src/agentpolicy/`, an 80-line hook and the policy files.

*Which processes stay running in the demo?*
Three, each in its own terminal. `make dispatcher` runs the `openshell` poller and `on-work.sh`, with `dispatcher/hook.sh` deciding the policy for each session. `make reviewer` rules on every access rule an agent proposes, applying the proof first and the review mode second. `make audit` gathers each sandbox's denied decisions and its allowed ones, which are the evidence for promoting and shrinking the starting policy. Beforehand, `make openshell-settings` turns proposals on, gateway auto-approval off and OCSF JSON on.

*Which credentials are involved?*
`make apply` runs `ant apply` on `agents/` and `environments/`, creating the demo agent, the reviewer and an environment for each, and maps the worker environment to the `hello` profile. You then mint that environment's key in the Console and set it as `ANTHROPIC_ENVIRONMENT_KEY` in `.env`. That file is acceptable for the demo, while production should keep the key in a secrets manager. Separately, `make demo` creates its two sessions with your own credentials, from `ant auth login` or `ANTHROPIC_API_KEY`.

*Who is it for?*
It suits teams that self-host sandboxes for several kinds of agents, have one person set limits and another operate, and must later show that the limits held. It does not suit multi-host setups, agents whose risk is in MCP servers or web tools (these never pass through a sandbox), or cases that one static `policy.yaml` in `../openshell` already covers.